A freelance Python developer already has a plain function that returns the names of a client's contract templates. He wants an MCP (Model Context Protocol) client to be able to read that list from his server and isn't sure how to register the function.

He needs to turn it into a resource, MCP's feature for exposing data. In the MCP Python SDK, this is done with the `@mcp.resource()` decorator. He passes it the resource's URI and a `mime_type` describing the returned data:

```python
@mcp.resource(
    "docs://documents",
    mime_type="application/json"
)
def list_docs() -> list[str]:
    return list(docs.keys())
```

The same decorator serves both resource types. A fixed URI like the one above makes a direct resource, while a URI with a parameter, such as `docs://documents/{doc_id}`, makes a templated resource.